Gabriela nearly changed the wrong saved sign-in. She works on a parking-permit chatbot for a university and keeps two `ant` CLI profiles, the named sign-ins that the Claude API's command-line tool stores: `default` for daily work and `other-ws` for a second workspace. She meant to edit `other-ws` but had typed the command without saying so.

A command that names no profile uses the active profile, which is `default` until another one is made active. The `--profile` flag selects the profile that `ant profile get` reads or that `ant profile set` changes:

```bash
ant profile get --profile other-ws
ant profile set workspace_id wrkspc_01... --profile other-ws
```

With the flag in place, both commands act on `other-ws`. The `workspace_id` edit above changes only the profile config, so existing credentials keep their old workspace until she runs `ant auth login` again under `other-ws`.